An application has finished with the vault that held a user's MCP server credentials in Claude Managed Agents and wants to archive it. The only data the Go call carries is the vault's ID, the `vault.ID` obtained at creation. An empty params struct still follows the ID as the last argument. The beta method is `client.Beta.Vaults.Archive`, paired with `anthropic.BetaVaultArchiveParams{}`.

```go
if _, err := client.Beta.Vaults.Archive(ctx, vault.ID, anthropic.BetaVaultArchiveParams{}); err != nil {
    panic(err)
}
```